Tokenization, Embedding, Contextualization, and Generation are the four stages through which Claude processes a request after Google Cloud's Vertex AI receives it. Tokenization splits the input into small chunks called tokens. Embedding converts each token into a long list of numbers. Contextualization adjusts those numbers according to neighboring tokens. Generation produces probabilities for the next word and selects one.